**My agent's `edit` to a memory file returned success, then a bit later the file held different content. No error anywhere in the session. Self-hosted Managed Agents. What happened?**

That pattern matches a sync conflict, which self-hosted Claude Managed Agents sandboxes resolve in favor of the store. If the agent changes a file that also changed remotely since the last sync, `EnvironmentWorker` keeps the memory store's version at the next sync and overwrites the local file.

The `write` or `edit` call itself still succeeds, and no error is passed to the agent. The only report is a warning in the worker's log, so look there rather than in the session's events. To recover, the agent can re-read the file and apply its change again on top of the store's version.